A client paging through Workspaces on the Claude API needs to know when to stop. Each response from the beta List Workspaces endpoint, `GET /v1/organizations/workspaces`, carries a boolean that says whether additional results remain in the direction being paged, and that field is `has_more`. It sits beside three other fields: the `BetaWorkspace` objects themselves in the `data` array, plus `first_id` and `last_id`, which mark the start and end of the current page.